New hires at a ski resort quiz an assistant about the same long operations manual all season, and each answer points to a passage. The developer wonders which part of this repeated work can be reused.

In the Claude API, prompt caching works with citations. The citation blocks generated in responses cannot be cached directly, but the document they reference can. Add `cache_control` to the top-level document block, next to the citations setting. The document has to reach the minimum cacheable length. Later requests with the same manual benefit from the cached content, and Claude can still respond with citations. With the Python SDK:

```python
client = anthropic.Anthropic()

response = client.messages.create(
    model="claude-opus-5-6",
    max_tokens=1024,
    messages=[{
        "role": "user",
        "content": [
            {
                "type": "document",
                "source": {"type": "text", "media_type": "text/plain", "data": manual},
                "citations": {"enabled": True},
                "cache_control": {"type": "ephemeral"},
            },
            {"type": "text", "text": "When do the lifts close?"},
        ],
    }],
)
```